The operations developer at a ski resort group automates chores in a low-code workflow tool whose only connector is a generic "send HTTP request" step. She wants one workflow to read how Claude is configured in the resorts' Slack channels, and she needs to know what to type into the step herself.

The fit is the Claude Tag API, which configures and audits Claude Tag, meaning Claude working as a teammate in Slack. Two conditions apply. Only Claude Enterprise organizations can use the API. It is also in beta, so every request must send `experimental-claude-tag-2026-10-21` in its beta header.

Because her tool builds raw requests, she adds that value to each HTTP step, reads and writes alike. A colleague who runs the same calls through the SDK or the `ant` CLI adds nothing, since both send the beta header automatically.